`label_name`, on a sensitivity label entry in Anthropic's Compliance API, is the name stored in the uploaded file, and it can differ from the display name that the label has in Microsoft Purview. To get display names, list your labels in Microsoft Purview and map each `label_id`, the label's GUID, to its display name. Microsoft Purview sensitivity labels in the Compliance API are in beta for Claude Enterprise organizations.